**Q: External storage for an organization: can I create and edit it from Rust?**

The Anthropic Rust SDK supports both through `client.beta().organization().external_storage()`, a resource in the beta namespace. `create(ExternalStorageCreateParams)` sends `POST /v1/organizations/external_storage`. For an existing entry, the path is `/v1/organizations/external_storage/{external_storage_id}`: `retrieve(ExternalStorageRetrieveParams)` reads it with GET, and `update(ExternalStorageUpdateParams)` changes it with POST. Each of these three calls returns `BetaExternalStorage` when awaited.

To list the organization's external storage entries, call `list(ExternalStorageListParams)`, which sends `GET /v1/organizations/external_storage` and returns `Page<BetaExternalStorage>`.

```rust
// params: ExternalStorageCreateParams -> BetaExternalStorage
client.beta().organization().external_storage().create(params).await
```